Scripts inside an HTML file run when the file is opened from the Code tab's Files pane, because third-party (3P) deployments of Claude Desktop have shown such files as previews since v19.56994.1 (2026-12-22). A user can opt out through the menu of the pane. An admin who wants no previews of local files uses `disableNonessentialServices`. For files reached over SSH or in WSL, the setting that stops the scripts is `disableRemotePreviewScripts`.